The custom label can appear in Claude on a connector that originally came from the Connectors Directory, the catalog of MCP servers for Claude products. This happens after the provider updates the endpoint URL behind its listing. A connector added before the update no longer matches that listing, so Claude stops showing it as a named directory connector and marks it as a custom connector. The connection itself continues to work on its original endpoint.